Users of a grant-writing app stare at a spinner while a subagent drafts the budget narrative. The app, built on Claude Managed Agents, already shows the main agent's text as it appears, but the subagent's work arrives only when finished.

Event deltas are previews of message text while the model is still generating it. On July 22, 2026, session thread event streams gained them. The thread endpoint began accepting the same `event_deltas[]` query parameter as the session-level stream:

```
GET /v1/sessions/{session_id}/threads/{thread_id}/stream
```

The app opens this stream for the subagent's thread, passes `event_deltas[]`, and displays the draft as it grows.

A connection previews only the thread that it is reading. If a second subagent writes the project timeline, previewing that text takes a connection to that subagent's own thread stream.